**Which error codes should my handler expect from the Claude API when deleting an organization webhook endpoint, and where in the response do I find them?**

The beta Delete Organization Webhook Endpoint method, `DELETE /v1/organizations/webhooks/{webhook_endpoint_id}`, lists one code of its own: `sandbox_egress_restricted`, which comes with HTTP status 403. You find it in the response body as the value of `error.details.error_code`.

Your handler shouldn't stop there, since this method, like any other in the Claude API, can also return the general HTTP errors. Plan for `404` as well. It appears when the `anthropic-beta: webhooks-2026-10-07` header is missing or when Anthropic hasn't yet turned organization webhook endpoints on for your organization.